**Q: On Claude Models on Google Cloud (Anthropic managed), the Console won't let me edit the inference geo settings. How do I make US the workspace default?**

You can't on this platform, and it isn't a permissions problem. Every workspace on Claude Models on Google Cloud (Anthropic managed) allows all inference geos and has `"global"` as its default. The Claude Console displays both settings as read-only. Workspace geo, which governs storage at rest and endpoint processing, isn't configurable there either.

The request-level parameter is supported, so US-only inference comes from setting `inference_geo: "us"` on each request, using a Claude 4.6 or later model. Any request that omits the parameter uses `"global"`, meaning that inference may run in any available geography.